# Test plan for asynchronous download reporting

Use these cases to verify an executor for Claude's browser use tool (`browser_toolset_20260801`, Claude API). Downloads run asynchronously and can outlast the call that began them, so the executor reports events in the `state_changes` list of a `browser_state` block and links them with a `download_id` it assigns.

**Case A: slow file.** Click a download link, then run `read_page`, then `screenshot`, and let the file finish during the screenshot.

- The click's result has `download_started` with a non-empty ID, `dl-1`.
- The `read_page` result has no entry for `dl-1`, because each event is reported once.
- The screenshot's result has the image, the text `Screenshot captured.`, and this block:

```json
{
  "type": "browser_state",
  "tabs": [
    { "tab_id": "tab-2", "title": "Pricing", "url": "https://example.com/pricing", "active": true }
  ],
  "state_changes": [
    {
      "type": "download_completed",
      "download_id": "dl-1",
      "url": "https://example.com/pricing/price-list.csv",
      "path": "/home/user/downloads/price-list.csv",
      "size_bytes": 48213
    }
  ]
}
```

Here `tabs` is the full inventory, with a single tab open. After the text and a blank line, the API renders a line like `Download completed with download_id: dl-1, URL: "https://example.com/pricing/price-list.csv". Saved to "/home/user/downloads/price-list.csv". Size: 48213 bytes.`

**Case B: instant file.** The download starts and ends within the click. Expect `download_completed` alone, since a block holds at most one entry per `download_id`.

**Case C: redirected file.** The link redirects to another host with a signed query string. Expect `download_started` to carry the final serving URL rather than the link's address, with unwanted query parameters removed. Confirm that the server-supplied URL is sanitized before it is reported and before any filesystem path is built from it.